**Do we need a fresh AWS account after `already_registered`?**

*Provisioning a new account takes us weeks. Please say no.*

No. If another Anthropic organization has used the AWS account, you can keep it. First confirm that you deployed Anthropic's setup file for this particular bucket, then call activate again.

Here is what the failure means. In Enterprise Frontier Safeguards (beta), activating Amazon S3 External Storage through the Admin API can return `failed_checks` holding a single object whose `check` is `already_registered`. Either another Anthropic organization has used part of this setup, or the bucket name is in use in a different AWS account. Past use can linger, because External Storage that belonged to a deleted organization can still count.